Where speed counts most and Claude should reason as little as it can, the matching effort level for adaptive thinking is `low`. If a moderate amount is wanted, with room to skip thinking on routine questions, that is `medium`. For reasoning on most requests that benefit, going deep on complex ones, Claude Platform offers `high`. A thinking block remains optional at each of them.